**Both size limits, `limits.max_event_read_bytes` and `limits.max_model_request_bytes`, got bumped after our upgrade. I was going to paste them into the old config no matter which self-hosted Claude Managed Agents version we land on. OK?**

That depends on the target version. In general, yes: copy the raised values into the old release's files, because a session that has outgrown the old release's limits ends permanently at its next turn.

The exception is 0.16.x or earlier. Those releases don't start with either setting, so leave both out when you return to one of them. Confirm which release you're rolling back to before editing the files.